**Admitting remote MCP servers while limiting local ones**

A Code session in Claude Desktop on 3P can be given an `allowedMcpServers` list that lets in remote MCP servers plus the local servers of some of the organization's plugins, paired with `allowManagedMcpServersOnly`. The app delivers both as managed policy, replaceable by a separate Claude Code policy, and the presence or absence of `managedMcpServers` makes no difference. Two conditions trigger it together: `allowedPluginMcpServers` is left unset, and `isLocalDevMcpEnabled` has the value `false`.